**Can Claude do anything with my Canva account?**

Yes, through the Canva connector, which is listed in the Claude marketplace on claude.com. A connector gives Claude a set of tools for working with an outside service, and this one covers Canva designs. Its listing sums up the purpose in one line: "Search, create, autofill, and export Canva designs." In practice that names four kinds of work a user can do from Claude: looking for existing designs, making new ones, autofilling designs and exporting them. The marketplace page has an "Add to Claude" link for adding the connector.